In Python and TypeScript, `AnthropicGoogleCloud` is the class name of the SDK client for Claude Models on Google Cloud (Anthropic managed). The client is in beta. It resolves your Google credentials, and it builds the base URL from your project, location and workspace ID.

Python installs it through an extra on the `anthropic` package:

```bash
pip install -U "anthropic[google_cloud]"
```

TypeScript installs it from npm:

```bash
npm install @anthropic-ai/google-cloud-sdk
```